For a quarterly review, an engineer at a ski resort lift-ticket app wants a whole week of Claude Code activity and looks for start and end parameters. The Claude Code Analytics API, an Admin API endpoint, reports on one day per call, so a week takes at least seven requests.

The day is chosen with `starting_at`, a required string holding a UTC date in YYYY-MM-DD format:

```bash
curl "https://api.anthropic.com/v1/organizations/usage_report/claude_code?\
starting_at=2025-09-08" \
  -H "anthropic-version: 2026-10-21" \
  -H "x-api-key: $ANTHROPIC_ADMIN_KEY"
```

What comes back is formatted differently. Each record's `date` is a complete RFC 3339 UTC timestamp such as `2025-09-08T00:00:00Z`, so his code sends plain dates and parses timestamps. Responses include only data older than 1 hour. The API is offered on the Claude API; on Claude Platform on AWS, Claude Code usage appears on the **Usage** page in the Claude Console instead.